**`/permissions` and `settings.json` in Claude Code 1.0.7**

`/permissions` became the new name of Claude Code's `/allowed-tools` command in version 1.0.7, released June 2, 2025. That release made two further configuration changes. It migrated the `allowedTools` and `ignorePatterns` settings out of `.claude.json` and into `settings.json`. It also deprecated the `claude config` commands in favor of editing `settings.json`.